Anthropic's "Common workflow patterns for AI agents—and when to use them" (March 5, 2026) names three things to consider once a workflow pattern has been selected. Failure handling means defining fallback behavior and retry logic for each step. Latency and cost constraints determine how many agents can run and how many iterations are affordable. Measuring improvement means setting a baseline with a single agent so that it is possible to tell whether the workflow actually helps.